An admin auditing a data validation Skill wants to know when it was last tested and how it did, then which MCP servers, packages or external services it needs. An enterprise that catalogs its Agent Skills in an internal registry has a place for each. The last evaluation's date and results go under Evaluation status, and the required servers, packages and services go under Dependencies.